Before the agent in riv2025-long-horizon-coding-agent-demo can write any code, its container needs four things: a GitHub token from AWS Secrets Manager, a clone of the harness repo, an SSH setup and a post-commit git hook. In this archived Anthropic repository, `bedrock_entrypoint.py` performs those steps. Once they are done, the app specification in `BUILD_PLAN.md` and the system prompts are loaded, a first message goes to Claude through the Claude Agent SDK, and tool calls are handled in an async loop. All of that second stage lives in `claude_code.py`.